Before a community radio station's playlist agent runs for the first time, its developer wants the station's airplay rules waiting for it, so that day one doesn't begin with an empty notebook.

Claude Managed Agents allows an optional step called seeding: pre-loading reference material into a memory store (public beta, text files that persist across sessions) ahead of any session. In Python, the store ID is passed as the first positional argument:

```python
client.beta.memory_stores.memories.create(
    store.id,
    path="/airplay_rules.md",
    content="No artist repeats within two hours. Local acts open each hour.",
)
```

`memories.create` never overwrites. If a memory already occupies that `path`, perhaps because the deploy script ran twice, the call returns `409` with `memory_path_conflict_error`, and the error carries the `conflicting_memory_id` of the existing memory. That ID identifies the memory to change with `memories.update`. Keep credentials, API keys and tokens out of seeded content.